Quiz questions used to trickle onto the screen of a trivia game as Claude produced them. After the developer turned `add_questions` into a strict tool, whole batches started landing in big pieces, sometimes only at the very end. The setting for live delivery is still in the definition.

This is expected behavior on the Claude API. Fine-grained tool streaming (`eager_input_streaming` set to `true`) normally delivers tool input as Claude generates it. A strict tool's input, however, can arrive in larger parts, or all at once when the call ends, and turning fine-grained streaming on doesn't prevent that. The game's display should not count on a steady flow from `add_questions`.

Strict calls carry a further caution: the block can stay open with its input cut short. The game should run the tool only on stop reason `tool_use` and never send an open block back.